`page_location` is the type of citation that the Claude API returns for a PDF document. Its fields are `cited_text`, `document_index`, `document_title`, `start_page_number`, and `end_page_number`. The start page is 1-indexed, while the end page is exclusive and therefore not part of the range. This example covers page 1 only:

```json
{
  "type": "page_location",
  "cited_text": "The exact text being cited",
  "document_index": 0,
  "document_title": "Document Title",
  "start_page_number": 1,
  "end_page_number": 2
}
```